Several alerts arriving at once, or alerts tied to an incident that is already open, should yield a single diagnosis that names every alert it accounts for, never a separate post for each. In Anthropic's oncall-kit, Claude is told to compare the watched channels before diagnosing, to use the repo's triage skill, and to reply in the alert's thread. Its authority stops at suggestions: "Propose fixes only — never execute anything." These instructions make up routine 2 of the kit's `routines.md` template, the alert-watch routine.